Claude Design, Claude Slides and Claude Docs are beta features, and none of the three is available yet for HIPAA-ready Claude Enterprise organizations. Their status differs from that of features that such an organization can use without coverage under Anthropic's Business Associate Agreement (BAA). Anthropic's BAA also excludes Claude Design, Claude Slides and Claude Docs as features currently in beta.